**Where's the Console UI for Managed Agents sessions? A coworker can't get into it.**

Start at the Sessions page in the Claude Console, `platform.claude.com/sessions`. It lists all of the workspace's Claude Managed Agents (beta) sessions, and each row gives the status, agent, token usage, cost, creator and creation time. Selecting a session opens the session viewer, the interface for inspecting what the agent did without writing code.

As for your coworker, check their role first. Only Developers and Admins have access to the session viewer, so someone with neither role can't open it.